**Q: I can't decide whether my app needs an agent or a workflow. Does Claude Academy's Google Cloud course go into that distinction?**

"Agents and workflows" is the module to look at. It is the last topic module of the Claude Academy course "Claude with Google Cloud's Vertex AI", and it includes a lesson titled "Workflows vs agents". Before that comparison, the module covers three kinds of workflow: parallelization, chaining and routing. On the agent side, it has lessons on agents and tools and on environment inspection. The quiz on agents and workflows closes the module, and the final assessment quiz comes directly after it.